**Q: Where do I apply to get our district its own Claude for Teachers organization? I got an impression that someone called Goodstack is involved. Who's that?**

Apply at claude.ai/k12districts. There you confirm that you're authorized and accept three documents: the US K-12 Terms of Service, the US K-12 Public Sector Addendum, and the US K-12 Data Processing Agreement. Goodstack is Anthropic's partner for the next step, which is confirming your affiliation with the school or district. When you're approved, you get an email with a link to your new organization. Apply with your school or district email address, and note that only one application can be open per email domain at a time.